**Questions and answers about D&B Finance Analytics with Claude**

*What does the product bring together?*
Its Claude marketplace listing says D&B Finance Analytics combines workflow capabilities with three kinds of D&B content: business intelligence, financial risk insights and predictive analytics.

*Why combine them?*
The aim given in the listing is that organizations can bring their credit and portfolio management processes directly into AI-driven workflows.

*How would a team watch over its portfolio?*
Monitoring portfolio health is one of the listed uses. A user can ask Claude which customers in the portfolio show elevated risk or signs of deterioration.

*Can it help decide where to start?*
Yes, prioritizing risk management activities is a separate listed use. The example prompt reads, "Which customers should I review first based on recent alerts, exposure, and risk changes?"

*How many tools does the listing provide, and what are they called?*
There are five: `fa_search_tool`, `get_company_ownership_tree`, `get_company_report`, `list_folders` and `manage_folder`.

*Is anything required in order to use it?*
The listing carries one note on this point: "Requires a D&B Finance Analytics license."

*Where do inquiries go?*
The listing directs inquiries to anthropicleads@dnb.com.